Requests like "nudge the people who didn't reply," "draft a follow-up," "write this cold email," "I need a sequence for this list," or "write it but don't make it sound like a robot" all ask for copy aimed at prospects or customers. In Anthropic's Small Business plugin, those phrasings point Claude to the outreach-composer skill, which applies whenever such copy is what the owner needs, including a single email. If no mail connector is available, outreach-composer switches to draft-only mode and produces text that can be pasted wherever the owner likes.